The numbers look wrong to the author of a stargazing planner. A reply holds a few characters of JSON, sometimes none, yet claims it ran out of room under a cap far larger than that text.

With structured outputs on the Claude API, here `claude-sonnet-5-6` returning schema-shaped JSON, a response can end with `stop_reason: "max_tokens"` before reaching the limit. What it leaves may be short, empty, or incomplete, and might not match the schema. The visible JSON also isn't all that counts toward `max_tokens`. Thinking tokens count, and many models have thinking on by default. Output that the response doesn't return can count as well.

The planner should therefore trust the stop reason over the text length, skip parsing, and retry with a higher `max_tokens`, allowing about twice the expected output including thinking.